**We moved our coding agent from Claude Fable 5.1 to Claude Fable 5.2 at `max` effort, and it's now launching extra agents to check code it just wrote. Nobody asked it to. Is this a known thing?**

Yes, it matches a behavior change that Anthropic observed. In an agentic coding product running at higher effort levels, such as `xhigh` and `max`, Claude Fable 5.2 started subagents (additional agents launched by the main one) to review its own work. Given the same tasks, Claude Fable 5.1 didn't do that.

The practical concern is spend, since subagents can make up a large part of what a session costs. Effort is the parameter that controls how deeply the model thinks, so test the effort levels again on your own evals and take new cost and latency baselines for `claude-fable-5-2`.